**Q: We measured better results from Claude Fable 5.1 at `max` effort, but the thinking phase drags. Can I trim it without dropping effort?**

Yes. At `xhigh` or `max`, add a note at the end of the user message. It opens like this:

```text
Everything produced in one reply, including any reasoning or drafting done before the reply, counts toward a single limit of about [max_tokens] tokens.
```

Substitute your request's real `max_tokens` value, such as 64,000, for `[max_tokens]`. The note should go on to say that composing the whole deliverable in reasoning and again in the reply doubles the turn without improving it. It should direct reasoning toward understanding the request, checking inputs, and settling structure and hard decisions. On prose and code requests, this makes Claude Fable 5.1's thinking much shorter.